In mid-2024, an estate agent named Lucia wanted Claude to draft a listing from twelve photos of a flat. She had been splitting the photos into small batches in the claude.ai chat and asked her agency's developer whether all twelve could be handed over at once.

The answer depended on where the images were sent. As recorded in the evaluation log of the Claude Cookbook guide "Retrieval augmented generation", published July 2, 2024 and reflecting the documentation of that time, the claude.ai interface allowed up to 5 images per turn, while the Messages API allowed up to 20 images per request. Twelve photos therefore needed at least three turns in claude.ai, but they fit into one Messages API request. A set of more than 20 photos would have needed splitting on the API as well. These figures describe the limits at that date.